Reviewing a pull request for a hiking-route planner on Claude Sonnet 5.6, a lead engineer wants a short rule for which edits to an ongoing conversation's requests leave Claude's earlier reasoning usable. The rule comes from the prefix check, which the Claude API runs on thinking blocks sent back to models with preserved thinking. It compares the content before each block with what was there when Claude produced the block.

Four kinds of difference are exempt:

- request parameters other than `system`, `tools`, and messages, such as `max_tokens`
- JSON formatting or key order
- `cache_control` markers
- a tool with `defer_loading: true` that nothing has referred to

A pull request that touches only these doesn't cause a failure. One that rewords a tool description Claude already sees, or edits an earlier message, does count as a change.